**Hitting a usage limit on Pro or Max in VS Code or JetBrains**

Pro and Max subscribers working in the VS Code or JetBrains panel of Claude Code see a banner about their usage limit. That banner gained a link on October 15, 2026, with the release of version 2.1.301. The link is labeled "Get more usage".